**Q: I figured the holdings-sanity subagent cleans up bad data, dropping a suspect position or filling in a missing cost basis. Does it?**

It doesn't. The `holdings-sanity` subagent in Claude for Financial Advisors never repairs data, drops a position or estimates a missing field. It only reports. For the `portfolio-rebalance-review` skill it returns a flag table, whose `Contaminates` column names the downstream figure each problem feeds, along with an explicit list of the checks that passed. The verdict sets the next move. `BLOCKING` means a flag would corrupt the drift table itself, so Claude resolves it with the advisor first. `FLAGS` means the review continues, with the caveats carried into the output.